**Middleware and `ctx.logger` in the Anthropic TypeScript SDK**

Middleware became a feature of the Anthropic TypeScript SDK client in version 0.101.0, released on 2026-06-05. `ctx.logger`, a logger for middleware, was not part of that first release. It followed four days later in version 0.103.0, dated 2026-06-09, so the two features have different minimum versions: 0.101.0 for middleware itself and 0.103.0 for the logger.